An internal admin dashboard at a publishing company should show all of the firm's workspaces on Claude Platform on AWS and offer a button to add one. The developer allowed both operations in IAM, pointing the `Resource` at an existing workspace's ARN, yet the role can do neither.

`aws-external-anthropic:ListWorkspaces` and `aws-external-anthropic:CreateWorkspace` are account-scoped operations. Specifying a workspace ARN on these actions has no effect, so the developer's statement does not grant them. They need `Resource: "*"`:

```json
{
  "Effect": "Allow",
  "Action": [
    "aws-external-anthropic:CreateWorkspace",
    "aws-external-anthropic:ListWorkspaces"
  ],
  "Resource": "*"
}
```

This goes into the policy as a separate statement, and any workspace-scoped permissions stay in their own statement with the ARN. The same rule applies to wildcards: allowing `aws-external-anthropic:*` on a workspace ARN silently filters out both of these account-scoped actions.